Two employees at a hotel chain both wear a "No cap" badge in the staff portal, yet one of them cannot use Claude beyond what the plan includes. The portal's developer labeled every empty or zero amount the same way.

In the Spend Limits API for Claude Enterprise, `amount` is nullable, and its meaning depends on the row. A member's effective row, from `GET /v1/organizations/spend_limits/effective`, holds the limit that actually applies. There, `null` means unlimited (no spend limit), while `"0"` means the member cannot use Claude beyond their plan's included usage.

A configured row, from `GET /v1/organizations/spend_limits/{id}`, says less: `null` only means no numeric spend limit is set. It cannot separate unlimited from included-usage-only. The badge should therefore be drawn from the effective row, with different labels for `null` and `"0"`. Both calls need an Enterprise Admin API key with `read:spend_limits`.